**Can I make `opus` in Claude Code mean one specific model?**

*Our team switches models with the short names, and I'd like each one to point at an exact model ID that we pick.*

Yes. Those short names are aliases, and Claude Code has an environment variable that pins each one. `ANTHROPIC_DEFAULT_OPUS_MODEL` sets the model ID that `opus` resolves to, `ANTHROPIC_DEFAULT_SONNET_MODEL` does it for `sonnet`, and `ANTHROPIC_DEFAULT_HAIKU_MODEL` for `haiku`. Put them under `env` in a settings file so they apply every time `claude` runs, replacing the placeholders with your IDs:

```json
{
  "env": {
    "ANTHROPIC_DEFAULT_OPUS_MODEL": "<opus-model-id>",
    "ANTHROPIC_DEFAULT_SONNET_MODEL": "<sonnet-model-id>",
    "ANTHROPIC_DEFAULT_HAIKU_MODEL": "<haiku-model-id>"
  }
}
```

The pins reach beyond the aliases: `opusplan` uses the Opus and Sonnet IDs, and Claude Code's background functionality uses the Haiku ID.